A graduate in her first month on an equity research desk has five years of forecast cash flows and wonders whether she can simply add them up. She can't, at least not in the Task 3 (Valuation Analysis) workflow of the initiating-coverage skill, part of the equity-research plugin in Anthropic's financial-services GitHub repository. Its discounted cash flow (DCF) step multiplies each year's unlevered free cash flow (FCF) by a discount factor based on the weighted average cost of capital (WACC), then sums the results:

```
PV of Projected FCF = Σ [FCFt / (1 + WACC)^t] for t = 1 to 5
```

In the workflow's illustrative example at a 10.8% WACC, 2025's $250M is multiplied by 0.9026 to give $226M, while 2029's $500M is multiplied by 0.5988 to give $299M. The five present values total $1,372M.